**Settings saved fine, yet no Transcripts are arriving**

*Our EFS workspace has bucket A under **Sealed Safety Data storage** and bucket B under **Safety Case and Transcript storage**. No errors on save. Bucket B is empty.*

The split is a likely cause. In Enterprise Frontier Safeguards (EFS, in beta), a workspace that uses both settings should have the same bucket selected for each. When the second setting names a different bucket, that bucket might not receive Transcripts (readable copies of a prompt and response) or Safety Cases, and a successful save doesn't prove otherwise.

Plan on one bucket holding both the Sealed Safety Data, which is encrypted in Anthropic's format and unreadable to your team, and the Transcripts and Safety Cases that your team reads.